**The Skill object returned by Get Skill**

The Skill object is the JSON body that the Claude API's Get Skill endpoint (`GET /v1/skills/{skill_id}`) returns with HTTP status 200. Its example has seven top-level fields: `id`, `created_at`, `display_name`, `latest_version_id`, `source`, `type` and `updated_at`.

```json
{
  "id": "skill_01JAbcdefghijklmnopqrstuvw",
  "created_at": "2024-10-30T23:58:27.427722Z",
  "display_name": "display_name",
  "latest_version_id": "latest_version_id",
  "source": {
    "type": "custom"
  },
  "type": "skill",
  "updated_at": "2024-10-30T23:58:27.427722Z"
}
```